**Can I compare the create response with the token I sent, to confirm that my `bearer` credential was saved in the Claude Tag Bundle correctly?**

You can compare everything except the secret. The Claude Tag API (beta, Claude Enterprise organizations only) returns a `bundle_credential` object, and for a `bearer` credential its `auth` shows the type and header names with no values. Store the `apc_` value in `id`, because later requests need it. All the fields appear here:

```json
{
  "type": "bundle_credential",
  "id": "apc_01SvpyRQK3nN6eH9uhRA7n1q",
  "bundle_id": "capp_011CZkZjLP1cWxj5EtMmdgbq",
  "display_name": "Billing API",
  "allowed_hosts": ["billing.example.com"],
  "path_prefixes": [],
  "auth": {
    "type": "bearer",
    "headers": [{ "name": "Authorization" }]
  },
  "read_only": false,
  "last_used_at": null,
  "created_at": "2026-12-10T09:30:12Z",
  "updated_at": "2026-12-10T09:30:12Z"
}
```